A sales operations manager tucked a group of Claude artifacts under a different team's folder, and a colleague now says it has vanished for him. The administrator checks the log, sees a zero, and nearly closes the ticket.

That zero is narrower than it looks. In the Compliance API activity feed (`GET /v1/compliance/activities`), a `claude_artifact_folder_moved` activity has two counts about folders containing the moved folder, directly or through other folders. `member_gained_count` counts people with whom such a folder was individually shared after the move and none was before. `member_lost_count` counts the reverse: individually shared before, none after.

People who gained or had access only another way, such as through a group or organization-wide sharing, are not counted, so zero does not mean nobody gained or lost access. Counted people can also have access another way, for example through the moved folder's own sharing. Both fields are absent when they could not be determined.